The `vertex` package of the Anthropic Go SDK supports Claude Models on Google Cloud (Google managed). It offers `vertex.WithGoogleAuth(ctx, region, projectID)` and `vertex.WithCredentials(ctx, region, projectID, creds)`, and you use one or the other. Both take a context, a region and a project ID, and the second also takes a credentials argument.

```go
import "github.com/anthropics/anthropic-sdk-go/v2/vertex"
```